**`/output-style` and prompt caching in Claude Code**

The `/output-style` command switches Claude Code's output style mid-session, and `/config` or the `outputStyle` setting does the same. Claude uses the new style starting with your next message. Claude Code delivers the style's instructions as a message in the conversation, so that request still reads the system prompt and the earlier conversation from the prompt cache.